**Questions and answers on keys, groups and tool permissions in the Anthropic Terraform provider**

*What did version 0.5.0 change?*
Released on 2026-12-21, version 0.5.0 of the public beta provider (`anthropics/anthropic`) removed the endpoint that deletes Admin API keys.

*Can an RBAC group leave the beta type and still be the same group?*
Yes, from version 0.4.0 (2026-12-18). `anthropic_beta_rbac_group`, `anthropic_beta_rbac_group_member` and `anthropic_beta_skill` can each switch to the type without `beta_` and keep the resource. The configuration needs the new type in the block and in its references, plus a `moved` block from the old address to the new one. A skill also drops `betas`. The move should be applied before any other change.

*Which Terraform version does that switch need?*
It needs Terraform 1.8 or later. The beta types stay available.

*What happens when a toolset on `anthropic_beta_agent` has no `permission_policy`?*
Since version 0.2.0 (2026-12-15), the omission means the default. For `mcp_toolset` that is `always_ask`, and for `agent_toolset_20260401` it is `always_allow`. A tool named in `configs` inherits the policy of its toolset's `default_config`, and the tools of a `configs` that the configuration leaves out are unaffected.

*How did an omitted policy behave before 0.2.0?*
Deleting the line left the policy in force. A later edit to `tools` then reset it, and the plan did not say so.